# Before you attach a managed policy: what compliance access comes with it

Managed IAM policies for Claude Platform on AWS bundle common permissions, and two questions show how much compliance access a bundle carries.

**Does the policy contain the `List*` wildcard?** If so, it includes `ListComplianceActivities`, and whoever receives it is authorized to read the Compliance API Activity Feed, the audit log that spans the entire organization. A colleague who only wanted to list models through such a policy receives that authorization as well.

**Is the policy `AnthropicFullAccess`?** If so, it brings all four actions of the Safety Cases API, through which a team reviews messages flagged by automated safety monitoring. Every other managed policy leaves them out. The four actions differ in what they expose:

| Action | Route | Reads flagged prompts and responses? |
| --- | --- | --- |
| `RevealAccountComplianceReviewCases` | `GET /v1/compliance/review/cases`, `GET /v1/compliance/review/cases/{id}` | No |
| `RevealAccountComplianceReviewNotices` | `GET /v1/compliance/review/notices` | No |
| `RevealAccountComplianceReviewItem` | `GET /v1/compliance/review/items/{id}` | Yes |
| `RespondToAccountComplianceReviewCase` | `POST /v1/compliance/review/cases/{id}/respond` | No |

Attaching `AnthropicFullAccess` therefore hands over message content along with everything else. A person who needs to see cases and notices without the messages is better served by a custom policy that names the first two actions with `Resource: "*"`. Any grant of these actions, managed or custom, should go only to principals trusted with all of the organization's Safety Cases and flagged messages.